Tomás, an engineering manager, is torn between two extremes. He can keep checking every small thing Claude does in his team's channel, or he can hand over the whole release process tomorrow and hope for the best.

For Claude Tag, the recommended route lies between them: extend trust a step at a time, per kind of task. Tomás starts with tasks whose results he checks. As he verifies more of Claude's work and comes to trust what it produces, he scopes it to larger pieces or projects that involve more continuous work and decision-making. The end point is an ongoing job that Claude runs.

Because trust grows per kind of task, he might give Claude more room on chasing stuck tickets while still checking each release summary. At every step he draws clear lines on which decisions come back to him.